A Claude Managed Agents (beta) client written in Rust should keep reading its session's SSE (server-sent events) stream even when a custom tool takes a long time or an approval waits on a person. Doing that work directly in the loop around `stream.try_next()` stalls it, and calls get answered one at a time. The fix is to hand slow tools and approvals to a separate task with `tokio::spawn`, which returns control to the loop while they run.

```rust
// inside the loop that calls stream.try_next()
tokio::spawn(async move {
    // slow tool or approval
});
```